A wrong segment, a missing geography or an unsuitable framework is best caught before any data has been gathered for a market sizing analysis. The user has a chance to do this, because Claude lays out what it intends to research ahead of pulling data. The place to look is the sidebar of Claude Cowork, where the research plan appears for review.